**Q: We'd love everyone to get our company's remote MCP servers in Claude Code without taking away the ones they've set up themselves. Is that possible, and can people just delete ours?**

Use the `managedMcpServers` setting. It gives every Claude Code user the remote MCP servers you list, alongside their own. It takes effect only from a managed settings source: server-managed settings, a gateway policy, `managed-settings.json`, an MDM profile, or the HKLM registry. Anywhere else it does nothing.

Users can't remove these servers locally. Running `claude mcp remove` on one fails with:

```
MCP server "<name>" is provided by your organization (managed settings) and cannot be removed locally.
```